`--add-dir` directories in Claude Code can contribute the settings `extraKnownMarketplaces` and `enabledPlugins`. Since version 2.1.319, such a directory contributes `extraKnownMarketplaces` only once that directory's own trust dialog has been accepted. The same condition applies to `enabledPlugins` in interactive sessions. The trust dialog that counts is the one for the added directory itself.

```
--add-dir
extraKnownMarketplaces
enabledPlugins
```